Agent harness code may have been written for older models, in its loop limits, its sub-agents, its context management, the reminders it injects or the code it runs at session start. Since version 2.1.335, Claude Code has had a command that locates code of this kind and presents its suggested fixes in the form of a diff. That command is `/claude-api harness-audit`.